**Putting `renewable_energy.pptx` on disk**

A deck generated by an Agent Skill reaches the system temp directory in four moves with the Claude Python SDK: confirm that a file ID exists, compose the target path, fetch the content from the Files API and write it out. With `tempfile` and `Path` imported, `client` set up and `file_id` taken from the response:

```python
if file_id:
    output_path = Path(tempfile.gettempdir()) / "renewable_energy.pptx"
    file_content = client.files.download(file_id=file_id)
    file_content.write_to_file(output_path)
    print(f"Presentation saved to {output_path}")
```

Fetching is done by `client.files.download`, and writing by `write_to_file` on the object that it returns.